An organization with a proxy for model or API traffic already in place does not have to deploy Claude apps gateway, because Claude Code works with an existing LLM gateway or API gateway too. Such products come with no endorsement, maintenance or audit from Anthropic. Sending Claude Code's requests to non-Claude models is unsupported through any gateway at all.